**Just installed `ant` and I'm staring at a prompt. Is there a built-in way to explore it without leaving the terminal?**

There is, at two levels. `ant --help` lists the resources that the Anthropic CLI exposes, and appending `--help` to any subcommand shows the flags that it accepts.

```sh
ant --help
ant beta:agents create --help
ant beta:sessions:events list --help
```

Start at the top to find the resource name, then move to the subcommand you want. Commands follow the pattern `ant <resource>[:<subresource>] <action> [flags]`, so you put `--help` where the flags would go. Beta resources such as agents and sessions need the `beta:` prefix, while `models` and `messages` are typed without it.